**Q: If I limit the Claude GitHub App to approved repos, I've completely locked down what Claude Code cloud sessions can read. Or am I missing something?**

You're missing one route. Limiting the Claude GitHub App to approved repositories does control what cloud sessions can clone and push, but developers can still upload a local repository from the terminal. Anthropic's enterprise guide to securing coding agents (November 23, 2026) says there is no full lock on what cloud sessions can read.

As a baseline, meaning a centrally set starting point, cloud sessions use the same Read deny rules as local sessions, which block reads of sensitive paths. Restricting the GitHub App adds control over repositories on top of those rules.